`org.type` is an attribute on `agent.query`, the root span that Claude for M365 (the add-in for Excel, PowerPoint, Word, and Outlook) sends to a custom OpenTelemetry collector for each user turn. It gives the plan type of the user's Claude organization, such as `claude_team` or `claude_enterprise`. With a Claude for Government sign-in it has the fixed value `external_gateway`. The attribute is sent only with a Claude account or Claude for Government sign-in, so members who sign in through the Enterprise Admin Console do not get it.